A request to Tres Finance whose variable keys join words with underscores, the style known as snake_case, is rejected. Keys have to be written in camelCase, with each word after the first capitalized, as in these two from the `triggerCommit` data-collection mutation:

```
balancesOnly
internalAccountIds
```

The requirement covers every variable key, and the component that enforces it is the TRES GraphQL API. The warning appears in `tres-data-collection-commit`, a skill in the TRES Finance plugin for Claude Code.